**Design note: keeping a slow build tool eligible for async calls**

*Context.* A coding agent on the Claude Messages API has a custom `run_build` tool that takes many minutes. The agent also uses programmatic tool calling, in which code that Claude writes can call the application's tools. The goal is to use async tools for builds: answer each call immediately with a `tool_result` whose `status` is `"running"`, then send the outcome in a later `tool_result`.

*Constraint.* The two features can appear in one request, but calls made through programmatic tool calling can't be async. The same limit applies to server tool calls and MCP connector calls. For a custom tool, eligibility depends on who made the call. When the `caller` field of a `tool_use` block names code execution, Claude's code made the call, and the only valid answer is a final result. A direct call from Claude can be answered with a running result.

*Decision.* `run_build` is restricted to direct calls. Its definition includes this field:

```json
"allowed_callers": ["direct"]
```

Omitting `allowed_callers` has the same effect. Either way, Claude calls the tool itself instead of from its code. Making a given call async requires no other change to the tool's definition, because the application chooses that when it answers. The wait tool, which Claude calls when it has nothing else to do until a result arrives, must also be declared in `tools`.

*Consequences.* Tools that remain callable from Claude's code still produce `tool_use` blocks with a code execution `caller`, so the dispatcher checks that field and returns final results for them. A build that finishes at that moment doesn't have to be held back: its late result can be placed in the same `user` message as the final result for the code's call.